Kwame founded a small architecture practice and created its Claude Team organization from the account he had always used. He searches the settings on his phone, then on his laptop, for a way to pull his old chats into the practice's workspace and finds nothing.

Two conditions are in his way. A voluntary migration starts only in Claude on the web or in Claude Desktop, never in the mobile apps. It also starts from the organization account, and owning the Team organization doesn't change that. Kwame is still signed in to his personal account, where the option doesn't appear.

On the laptop, he clicks his initials or name in the lower left corner, selects his organization, and opens Settings > Account > Close your personal account. The label sounds final, but a move begins there too, and nothing closes until he confirms.